# Troubleshooting: a Claude Code Remote Control session stopped, resumed or changed

Remote Control connects clients such as a phone or claude.ai/code to a Claude Code session hosted on a computer, in a terminal, Claude Code Desktop or VS Code. Each entry below traces a symptom to a change in Claude Code 2.1.234 (August 17, 2026).

**The session stopped just after I signed in on the computer.**
Check which account you used. Signing the computer in to a different claude.ai account or organization began stopping the running Remote Control session within seconds, with an explanation. Earlier versions produced a misleading HTTP 404 hours later.

**The effort level changed, and I never touched the computer.**
Look at the connected clients. Effort picks made on a phone or on claude.ai/code began applying to sessions hosted in a terminal, Desktop or VS Code, and the session began publishing its effort level to connected clients.

**My phone shows a new permission mode.**
Sessions started from Desktop or VS Code began keeping phones and claude.ai/code updated as the permission mode changes. Model changes began reaching claude.ai/code.

**Work resumed by itself after a usage limit.**
Claude Code began continuing a session automatically when a claude.ai usage limit resets. To stop that, open `/config` and turn off "Continue automatically at usage limit".

**My `/goal` is gone.**
Look for a notice. A goal began clearing itself, rather than staying armed, when a turn dies on an unrecoverable error such as a context overflow, revoked auth or an exhausted credit balance.